**API-added text in Inference hooks transcripts**

Text that the API adds is short text meant for Claude, and it can appear in the transcript an Inference hooks AI security server receives. Two examples are a header placed in a result and a prefix on each line of late output, meaning output from an async tool sent after the conversation has left the call behind. Rules tied to the start of a line, or spanning several lines, can miss that output. Servers for this Claude Enterprise-only feature should match inside a line where they can.